Up to and including Claude Code v2.1.274, the setting `CLAUDE_CODE_REPL=1`, passed in the `env` option of the TypeScript Agent SDK, enabled an earlier, experimental tool. That older tool shares its name with the one that now executes JavaScript written by Claude in Code Mode. In both cases the tool name is `REPL`.